A QA tester at an insurance call center files two bugs against an in-house notes tool. When an agent clicks over to another customer, the old text stays on screen. When a conversation finishes, half-written drafts linger.

Both bugs map to steps in the agent notes app scenario for Zoom Contact Center, part of the partner-built Zoom plugin in Anthropic's knowledge-work-plugins repository. In that scenario, the app uses the Zoom Apps SDK and stores notes by `engagementId`, the identifier of an engagement (a customer interaction). Two events drive the rest:

- On `onEngagementContextChange`, the app swaps its UI state to the selected engagement.
- On `onEngagementStatusChange` with the status `end`, the app finalizes or clears the engagement draft.

The first handler fixes the stale text after a switch. The second deals with leftover drafts, and the scenario leaves the choice between finalizing and clearing to the app.